**Q: What URL should my MCP Server Card be served from?**

The recommended location is your server's Streamable HTTP URL with `/server-card` appended:

```
<streamable-http-url>/server-card
```

SEP-2127 (MCP Server Cards, Final, created 2026-01-21) reserves that path for cards, the static documents that describe a remote Model Context Protocol server. It is a recommendation rather than a requirement, since a card can be hosted at any unreserved URI. For domain-level discovery, an AI Catalog (a protocol-agnostic way to identify AI artifacts) can link to or embed multiple cards.

The media types, the catalog format, and browser-oriented CORS and caching guidance are specified in `docs/discovery.md` in the `experimental-ext-server-card` repository.